**Two log entries for one weather lookup**

A developer adds a forecast function to a gardening chatbot built on Claude's Messages API. A user asks about frost, the function runs once, and the log shows two API requests. The developer suspects a duplicate send and starts writing code to suppress it.

Before doing that, it is worth comparing the log with Anthropic's example "Reading the requests of a Messages API tool loop." A tool call is Claude asking the application to run a function, and a tool loop is the exchange of requests and responses around such calls. In that example, one tool call has two requests and two responses behind it, the same count as in the chatbot's log.

The example follows both exchanges field by field, so the developer can check each logged request against it: https://platform.claude.com/docs/en/build-with-claude/thinking/examples/reading-the-requests-of-a-tool-loop.